**`client.beta.organization.invites` (Anthropic Python SDK, beta)**

`client.beta.organization.invites` manages organization invites through four beta methods. `create(**params)` sends POST /v1/organizations/invites, and `retrieve(invite_id)` sends GET /v1/organizations/invites/{invite_id}; both return a `BetaOrganizationInvite`. `list(**params)` sends GET /v1/organizations/invites and returns `SyncPage[BetaOrganizationInvite]`. `delete(invite_id)` sends DELETE /v1/organizations/invites/{invite_id} and returns an `InviteDeleteResponse`. There is no `update` method.

```python
# client is an Anthropic Python SDK client; params holds the request parameters
invite = client.beta.organization.invites.create(**params)
invite = client.beta.organization.invites.retrieve(invite_id)
page = client.beta.organization.invites.list(**params)
deleted = client.beta.organization.invites.delete(invite_id)
```